**Q: How should I test a shopping agent's memory with the commerce-builder eval approach?**

The commerce-evals skill in the commerce-builder plugin (anthropics/commerce-agents) treats memory as three cases:

1. A remark worth keeping is written.
2. An identifier or excluded content is refused, with nothing stored and no error shown to the person.
3. A stored fact changes the next session's pick.

The third case has a setup condition. Its query must return results that contain both the item the stored fact favors and the item the fact rules out. The skill says to run the search before writing the case.